**Q: California unlawful detainer timelines in the legal-clinic plugin's sanity-check ranges?**

Two rows cover unlawful detainer (UD) in the California plausibility bands of the legal-clinic plugin, part of Anthropic's claude-for-legal repository. A UD response, post-AB 2347, is put at about 10-14 calendar days after service. The actual deadline is computed in court days per California Code of Civil Procedure (CCP) § 1167 and § 12a, and the file says to confirm it against the current rule. A post-judgment UD motion to stay is put at about 5 calendar days, citing CCP § 918 and local rules, with a note that these are emergency timelines.

Both figures are rough windows for flagging a student's arithmetic errors, and the citations are `[model knowledge — verify]` unless the supervisor has replaced them.